A logistics team's document assistant gave a wrong answer about pallet limits, and Rafael cannot tell whether it pulled the wrong pages or had the right pages and answered badly. His only test so far is reading final replies and judging them by feel. The assistant uses retrieval augmented generation (RAG): a retrieval system finds relevant chunks of documents, and Claude writes an answer from them.

The Claude Cookbook RAG guide (published July 2, 2024) calls it critical to evaluate the retrieval system and the end-to-end system separately. Its evaluation data supports both measurements, since each question comes with the chunks that should be retrieved and with a correct answer. Rafael can compare the retrieved chunks with the expected ones to measure retrieval, then compare Claude's final reply with the correct answer to measure the full pipeline.